**Q: Just installed Windsor.ai for Organic Traffic in Claude. Where do I start?**

Start with the plugin's `organic-traffic-get-started` skill, which is built to take you from setup to a first answer. It covers signing in to the Windsor.ai organic traffic MCP (Model Context Protocol) server. It also covers connecting your data sources, such as Google Search Console, Google Analytics 4 (GA4) and Google Business Profile. The same skill handles reconnecting those sources, so it is useful after the first day as well as during the initial setup.